**The `eager_input_streaming=True` argument of `@beta_tool`**

`eager_input_streaming=True` is passed to the `@beta_tool` decorator when declaring a function for the streaming tool runner, `client.beta.messages.tool_runner(..., stream=True)`, a beta feature of the Claude API's Python SDK. It makes the tool's input arrive in the stream as Claude generates it. One consequence deserves attention: under eager streaming, the server stops validating that input.

```python
@beta_tool(eager_input_streaming=True)
def save_report(title: str, body: str) -> str:
    """Store a report."""
    ...
```